# Worked example: a forged route meets the Slack bridge's signature check

Suppose someone has credentials for the Anthropic workspace used by the Slack × Claude Managed Agents bridge, from `managed-agents/slack` in Anthropic's claude-quickstarts repository, and wants the bot to post their text in a channel.

**Attempt 1: forge the metadata.** They start a session on the same agent and set `slack_channel` and `slack_thread_ts` themselves. A handler that trusted those keys would post with the bot token, and a check of `session.agent.id` would not stop it, because agent IDs are not secrets. The bridge instead expects `slack_route_sig`, an HMAC that `src/agent.ts` stores at kickoff. The key derives from `SLACK_SIGNING_SECRET` and stays inside the bridge, and `src/managed-agents-webhook.ts` recomputes the value and compares in constant time before posting anything.

**Attempt 2: copy a real signature.** Metadata is readable to the same people who can forge it, so they lift `slack_route_sig` from a genuine session onto their own. The signed text covers the session ID along with the channel and thread, so the copy does not verify.

**Attempt 3: reuse the genuine session.** They send it another message and wait for the next idle. The signature is single-use: the bridge deletes it after delivering, or after deciding it never will, and refuses later idles. Only a retryable failure leaves it in place.

**The gap around the delete.** That remote delete can fail, and two idle events for one session carry different event ids. To cover both cases, the bridge remembers delivered sessions in memory and takes a per-session lock right after verifying.

Anyone forking the code should keep the verify call between the metadata read and the first Slack call, and keep the delete after the delivery.